Each time a customer photographs an old film camera, a resale shop's app sends one Messages API call asking Claude for background on the model. The developer wants that research drawn from two collector catalogs and is hunting for a beta flag or a separate setup step to make it happen.

Neither is listed as needed. In the Messages API, a web domain restriction is part of the request itself: the `web_search` or `web_fetch` tool carries an `allowed_domains` or `blocked_domains` field. For the shop, this field goes on the `web_search` tool:

```json
"allowed_domains": ["cameracatalog.example", "lensarchive.example"]
```

The tool can then reach only those hosts, whereas `blocked_domains` would name hosts it can never reach. This usage has Available status for all models, with no required beta header listed. The header `managed-agents-2026-04-01` belongs to Managed Agents, where the same feature is in Beta.